**How can I see timing for a Managed Agents thread?**

*Do I have to subtract timestamps myself to learn how long a thread took, or does the Claude API report time somewhere?*

The thread object carries timing figures of its own. In the example response for the beta Get Session Thread endpoint (`GET /v1/sessions/{session_id}/threads/{thread_id}`), which returns one execution thread of a Managed Agents session, there is a `stats` object with three fields:

```json
"stats": {
  "active_seconds": 0,
  "duration_seconds": 0,
  "startup_seconds": 0
}
```

As the names show, `active_seconds`, `duration_seconds` and `startup_seconds` are each counted in seconds, and all are 0 in the sample. An `active_seconds` field also appears in the separate `usage` object, so be specific about which path your code reads.